A data engineer hand-edited the description of the output shape that she wants from Claude Code, writing `"list"` where `"array"` belonged. Her command now quits with an error and returns no data.

The `--json-schema` flag of `claude -p`, used with `--output-format json`, expects a valid JSON Schema. If the value isn't one, `claude` exits with `Error: --json-schema is not a valid JSON Schema`, followed by the validator's diagnostic. That message concerns the schema she passed, so she should read the diagnostic, correct the schema and run the command again:

```bash
claude -p "Extract the main function names from auth.py" \
  --output-format json \
  --json-schema '{"type":"object","properties":{"functions":{"type":"array","items":{"type":"string"}}},"required":["functions"]}'
```

With a valid schema, the conforming data arrives in the response's `structured_output` field when the run produces it.